After a configuration change, the MCP gateway of a parking garage operator starts rejecting its rate-setting agent. The gateway's code reads `Authorization`, strips `Bearer`, and tries to verify what remains as the agent's signed token. The change had swapped `auth` for `agent_token_header` in the agent's MCP server entry.

On self-hosted Claude Managed Agents, that field decides where the agent token, a JWT naming the agent, travels:

* With `auth`, it arrives as `Authorization: Bearer <token>`, replacing a vault credential.
* With `agent_token_header`, it arrives in `Agent-Identity-Token`, and the value has no `Bearer` prefix.

Under the second field, `Authorization` carries the vault credential, the same as for an entry with neither field. The gateway had been verifying the wrong value. The fix is to read the token from `Agent-Identity-Token` as it stands and treat `Authorization` as the vault credential.